Buffer, the social media planning, scheduling and analysis tool offered as a plugin in the Claude Marketplace, names its intended users in its listing. The listing says it is built for three groups: small businesses, creators and marketing teams. It also names two goals those users have, which are posting to social media consistently and getting better insights into their content.